To have the requests made by Claude Code's VS Code extension trust an additional certificate file, name that file in the environment or in user settings. This works from release 2.1.307, which also brought both the extension's requests and its voice dictation in line with how the CLI filters trusted certificates. The variable that names the file is `NODE_EXTRA_CA_CERTS`.